A Go program that needs to create an invite to an organization, look one up, list the invites or delete one can do all four through a single beta service in the Anthropic Go SDK (anthropic-sdk-go). The requests go to `/v1/organizations/invites` or to `/v1/organizations/invites/{invite_id}` beneath it. The service is `client.Beta.Organization.Invites`, and its methods are `New`, `Get`, `List` and `Delete`. Below, `client` is the SDK client, `ctx` is a `context.Context`, and `body` and `query` are the params values for their methods.

```go
created, err := client.Beta.Organization.Invites.New(ctx, body)
invite, err := client.Beta.Organization.Invites.Get(ctx, inviteID)
page, err := client.Beta.Organization.Invites.List(ctx, query)
deleted, err := client.Beta.Organization.Invites.Delete(ctx, inviteID)
```